Every Monday, an equity research associate opens Claude, types a long request for a segment breakdown, and only afterward learns that part of the data can't be reached. He then rewrites the request and starts over.

A short availability check at the start of each financial analysis session with Claude fixes this. Before requesting any analysis, he asks which data the connected integrations can supply:

```
What S&P Global financial data can you access through Kensho?
```

```
Can you retrieve segment data through Daloopa?
```

Kensho is the integration for S&P Global market data and business relationships, and Daloopa is the one focused on SEC filings and fundamentals. The answers do two things for him. They stop him from asking for an analysis that depends on data Claude can't reach, and they tell him which integration to name for each kind of analysis he plans to run.